**What tools does the RingCentral Chat plugin for Claude expose? I'd like the exact names.**

The marketplace listing for RingCentral Chat, the Beta plugin connecting Claude to RingCentral Team Chat, shows nine tools:

- `about_ringcentral_mcp_tools`
- `find_person`
- `manage_adaptive_card`
- `manage_chat_item`
- `manage_incoming_webhook`
- `manage_post`
- `manage_team`
- `read_team_chat`
- `send_post`

Five of the nine names begin with `manage_`, while the remaining four are `about_ringcentral_mcp_tools`, `find_person`, `read_team_chat` and `send_post`. Because this is a Beta connector, the listing notes that functionality and server features may evolve based on community and user feedback.